"Which of these steps can we back out of later?" gets three different answers. A customer-managed key, once attached, stays attached for good. A customer-owned bucket leaves some room: the organization may switch to another one or stop using it, with the cost that stopping removes the workspace from the feature. The organization's access itself ends only through a request to the Anthropic account team. These uneven answers are why a team plans first when adopting Enterprise Frontier Safeguards (EFS), in beta on Claude Platform.